**Q: A colleague mentioned using Claude inside Outlook. What is that, and who is it meant for? I'm a consultant with a dozen client conversations going at once.**

Your colleague is describing Claude for Outlook, an add-in that puts Claude into your Outlook inbox and calendar. It was built for professionals whose work runs through email, and consultants tracking multiple client threads are one of the groups it was designed for. Other examples are private equity and investment banking associates managing deal flow, and in-house legal teams running counterparty negotiations. The add-in is generally available on the Pro, Max, Team, and Enterprise plans, but not on the Free plan. It requires a mailbox on Exchange Online through Microsoft 365.